**404 and 429 on the security posture endpoint**

On the Claude Compliance API endpoint `GET /v1/compliance/organizations/{organization_id}/security_posture`, a 404 covers three situations involving `organization_id`, the organization's UUID. The value may name no organization, it may name one that the API key cannot read, or it may name one whose security controls are not available. A 429 has a different meaning: the request went over a rate limit.